# Telling the two Amazon Bedrock offerings apart when a request sets `budget_tokens`

Two platform names that look nearly identical have different model lists for extended thinking, the legacy Messages API feature that sets a reasoning budget through `thinking.type: "enabled"` and `budget_tokens`. One is Amazon Bedrock and the other is Amazon Bedrock (bedrock-runtime).

| Model | Amazon Bedrock | Amazon Bedrock (bedrock-runtime) |
| --- | --- | --- |
| Claude Haiku 4.5 | Available | Available |
| Claude Opus 4.5 | Not listed | Available |
| Claude Opus 4.6 | Not listed | Deprecated |
| Claude Sonnet 4.6 | Not listed | Deprecated |

Each column is shared with other platforms. The left column also describes Microsoft Foundry hosted on Azure, where Claude Haiku 4.5 is likewise the only model listed. The right column also describes Claude Platform on AWS, Claude Models on Google Cloud (Anthropic managed), Claude Models on Google Cloud (Google managed) and Microsoft Foundry hosted on Anthropic. On all of those, Claude Opus 4.5 and Claude Haiku 4.5 have extended thinking available, and Claude Opus 4.6 and Claude Sonnet 4.6 have it deprecated.

Suppose an application calls Claude Opus 4.5 with a thinking budget through bedrock-runtime. A move to Claude Platform on AWS keeps the pairing available. A move to Amazon Bedrock leaves it without a listing.

Only the first row is the same in both columns, and that holds beyond AWS. Claude Haiku 4.5 is the one model with extended thinking available on every listed platform: the Claude API, both Amazon Bedrock variants, Claude Platform on AWS, both Google Cloud offerings and both Microsoft Foundry hostings. Extended thinking as a whole is still a deprecated legacy feature, and adaptive thinking is its recommended alternative.